Two places in a Keycloak realm hold the keys of a self-hosted Claude Managed Agents deployment that signs workload authorization grants. The identity provider has them in **Validating public key**, and the deployment's client has them on its **Keys** tab as a **JSON Web Key Set**. Both copies need replacing at once when the deployment has a new key set. To keep a removed key from continuing to work, finish by opening that client's **Settings** tab and clicking **Save**.